The rulebook for an amateur football league's scheduling agent changed overnight: the agent had "tidied" a file of fixture rules that volunteers maintain by hand. The developer wants the agent able to consult those rules but not rewrite them.

The rules sit in a Claude Managed Agents memory store (public beta), persistent text files mounted into a session as a directory. The `access` field of the `memory_store` resource controls this. Its default, `"read_write"`, lets the agent create, edit and delete files under the mount. The alternative is `"read_only"`:

```python
{"type": "memory_store", "memory_store_id": store.id, "access": "read_only"}
```

Enforcement depends on where the sandbox runs. On cloud sandboxes the mount is read-only at the filesystem level. On self-hosted sandboxes only the worker's `write`/`edit` tools and the upload path enforce the setting, so `bash` can still alter the local copy.